# Troubleshooting: 429 Errors from the Claude API

**Symptom**

Requests to the Claude API are returning 429 errors, and you suspect that your organization's rate limit is too low for the work you are sending.

**Background**

Your rate limit is tied to your organization's usage tier, which is one of the levels from Tier 1 to Tier 4. Since the limit depends on the tier, the tier is the first thing to look up when these errors make you doubt your limit.

**What to check**

1. Go to Settings > Limits.
2. Read the usage tier listed there for your organization.
3. Treat that tier as the explanation for the rate limit you have now.

**Reading the result**

Suppose Settings > Limits shows Tier 1, Tier 2 or Tier 3. Higher tiers remain above you, and the organization will be moved up automatically once it reaches certain thresholds while using the API. Your rate limit follows the tier, so the limit you are worried about is not necessarily permanent. Return to the same page later to see whether the tier has changed.

Suppose instead that it shows Tier 4. That is the highest level the automatic progression reaches, so further API use will not move the organization up automatically to another tier.

**If you want a different limit**

Custom rate limits are a separate matter from the tier system's automatic increases. An organization that is interested in a custom rate limit on the Claude API should contact Anthropic's Sales team.